Stable behavior and a stable prompt cache come from one setting when a Claude API application uses a custom Agent Skill, meaning a Skill you uploaded yourself. An application that tracks `"latest"` is exposed on both fronts: every new upload changes what it runs, and an upload that edits the Skill's description can also invalidate the cached prefix. Replacing `"latest"` with an exact version ID, such as `"version": "skver_01AbCdEfGhIjKlMnOpQrStUv"` in the Skill's entry of the Messages API `container`, addresses both. This practice is called pinning the version.